Some developers can start on the Claude API without purchasing credits separately, because their Claude subscription already provides API credits every month. The subscriptions with this benefit are the Max plan, the Ultra plan, and the Team plan, and the holder claims the included credits. The other entry routes are a credit purchase in the Claude Console (minimum $5 USD) and, for enterprise evaluations, a conversation with sales about a trial.